**Short replies, long summaries**

An application that expects brief answers from Claude might keep its token limit low. Once it enables threshold compaction on the Messages API (beta header `compact-2026-01-12`, edit type `compact_20260112`), that low limit constrains something else as well: the summary that the API writes when the conversation reaches the token threshold. A summary of a long conversation can itself be long, so the limit needs headroom for it. Anthropic's examples allow 16000. The request parameter in question is `max_tokens`.